**`allowed_callers` on the computer use and browser use toolsets**

`allowed_callers` is the Claude API tool field that says who may invoke a tool. On `computer_toolset_20260801` (computer use) and `browser_toolset_20260801` (browser use), the field accepts a single value, `"direct"`. As a result, neither toolset works with programmatic tool calling, the feature in which Claude's code calls tools inside a code execution container (`code_execution_20260120` or later). Tools that come from an MCP connector are under a restriction with the same effect: they cannot be called programmatically.